**I expected `sessions.create` to hand back the events I passed in, so I could store their IDs in my database. Was I wrong?**

On that point, yes. A Claude Managed Agents create response does not echo the contents of `initial_events`, the list of events sent at creation. The events do exist by then: each was persisted with a server-assigned ID before the response returned. To obtain the IDs, list the session's events afterwards. In the Python SDK:

```python
session = client.beta.sessions.create(
    agent=AGENT_ID,
    environment_id=ENVIRONMENT_ID,
    initial_events=[
        {"type": "user.message", "content": [{"type": "text", "text": "Summarize the open bugs."}]},
    ],
)
events = client.beta.sessions.events.list(session.id)
```

The extra call is only necessary if your application uses those IDs.